**The `web_search` and `web_fetch` rows on the agent form**

The `web_search` and `web_fetch` rows sit in the Built-in tools card of the agent form in the Claude Console. For an agent in Claude Managed Agents (beta header `managed-agents-2026-04-01`), they are where allowed or blocked domains are entered. Two other web tool settings are edited elsewhere: `max_content_tokens`, which caps fetched content, and `user_location`, which localizes search results, go in the Raw view of the agent's configuration.